Given a vault ID such as "vlt_01ABC...", how does PHP code archive that vault in Claude Managed Agents (beta)? Vaults store MCP (Model Context Protocol) server credentials, and archiving one needs only its ID. Unlike the credential calls, which name the vault with `vaultID:`, this call passes the ID positionally, with no argument name. The line is `$client->beta->vaults->archive($vault->id);`, where `$vault` is the object returned when the vault was created.